`event.id` is the deduplication key for Claude Managed Agents (beta) webhooks. It is the top-level `id` of the payload, it equals the `webhook-id` header, and it is unique for each event rather than for each delivery. An endpoint can receive one event more than once, so a second arrival of a known `event.id` is a retry that you can discard. This Python Flask sketch uses `seen`, your own record of handled IDs:

```python
if event.id in seen:
    return "", 200
seen.add(event.id)
```